A consultant configuring two crypto clients asks whether network fees and realized gains should be booked the same way for both. The tres-erp-rule-suggestions skill of the TRES Finance plugin for Claude Code ties the answer to each client's cost basis mode.

For a client in by_asset mode, where inventory is organized by asset class, fee and gain/loss rules can be global (no conditions), per-asset or per-wallet-group. The choice depends on how the chart of accounts is structured, and the skill tells Claude to ask the user.

For a client in by_wallet mode, where inventory is organized by wallet, these rules are typically per-wallet:

```
wallet=0x... → fee_account, gain_account, loss_account
```

The consultant should therefore check each client's mode first and, for the by_asset client, be ready to choose among the three options.